**Troubleshooting: a 400 after moving a JSON prompt off Claude Haiku 4.5**

*Symptom.* Python code that got clean JSON from `claude-haiku-4-5` returns a 400 once pointed at Claude Opus 5.5, Claude Sonnet 5.5, Claude Fable 5.1 or Claude Haiku 5.5. Its `messages` list ends with:

```python
{"role": "assistant", "content": "Here is the JSON requested:\n{"}
```

*Cause.* That entry is a prefill, a partial assistant message used to skip the preamble ahead of the JSON. All four current models reject a request that ends with an assistant message; the legacy Claude Haiku 4.5 alone accepts one. Even there, prefill rules out chain-of-thought reasoning before the JSON.

*Fix when the output must match a schema.* Delete the prefill and use structured outputs, which means setting `output_config.format` with a JSON schema. On current Claude models this guarantees conforming JSON.

*Fix with prompting alone.* Delete the prefill and turn to two techniques from the Claude Cookbook JSON mode recipe (March 3, 2024) that run on every model. A stop sequence eliminates text trailing the JSON. XML tags mark where the JSON sits: ask Claude to place the dictionary in `<athlete_sports>` tags, then extract it from the reply text, `message`.

```python
import json
import re

def extract_between_tags(tag: str, string: str, strip: bool = False) -> list[str]:
    ext_list = re.findall(f"<{tag}>(.+?)</{tag}>", string, re.DOTALL)
    if strip:
        ext_list = [e.strip() for e in ext_list]
    return ext_list

athlete_sports_dict = json.loads(extract_between_tags("athlete_sports", message)[0])
```

The `[0]` matters, because the function returns a list even when a single object was tagged. Matches come back untrimmed by default; set `strip` to true to have `.strip()` called on each of them.